Once a quarter, the HR coordinator at a regional airline walks the office with a clipboard and collects screenshots of everyone's Claude Academy course pages. The developer who maintains the HR system would rather fetch the same information with one request.

The Admin API on Claude Platform lists Claude Academy enrollments, each being one member's record in one course:

```
GET /v1/organizations/academy/enrollments
```

The request needs an active Enterprise Admin API key that has the `read:academy` scope. That key must be created in claude.ai, inside the Claude Enterprise organization whose enrollments the airline wants to read. Other keys won't do: a Console Admin API key and a Developer API key both fail with a 401, and so does a key that was disabled or deleted. An Enterprise Admin API key without `read:academy` gets a 403.